"Let's switch everything on for a week and roll it back if we don't like it," suggests a developer at a warehouse-inventory software company. The team is about to set up a Claude Platform workspace with Enterprise Frontier Safeguards (EFS) for its customers, using its own encryption key.

A full rollback isn't available, because two of the effects are permanent. First, Access Transparency, which records when Anthropic personnel access covered data, turns on for the workspace when EFS does, and it remains on. Second, once a customer-managed key is attached to the workspace, the attachment can't be undone. The key is optional, so the team should settle whether it wants one, and which one, before creating the workspace. When the key is created and validated through the Admin API beforehand, the team stops before the attach step and names the key in the request that creates the workspace.